**Chat and Cowork unified in reports by project**

Chat and Cowork unified brings Cowork's features into claude.ai chat. A chat there is one example of a session whose usage can have no project assigned when it occurs, and a Cowork session started on claude.ai is another. In Claude Platform's Usage and Cost Analytics API reports by project (beta, header `analytics-usage-cost-2026-08-24`), such unassigned usage stays in the rows with no project unless it's from before December 15, 2026 (UTC), in which case it can be listed under a project.